Sofia is porting a TypeScript agent to Python for her analytics team. The old code copied the whole parent environment into the agent's options so that the settings for the company's LLM gateway, its proxy in front of the model provider, would survive. She wonders whether she has to reproduce that copying.

In the Python Agent SDK she doesn't. `ClaudeAgentOptions(env=...)` merges on top of the inherited environment of the Claude Code process that the SDK spawns, so gateway variables set in the parent process carry through without spreading. She lists only what she wants to set:

```python
options = ClaudeAgentOptions(
    env={
        "ANTHROPIC_BASE_URL": "https://llm-gateway.example.com",
        "ANTHROPIC_AUTH_TOKEN": os.environ["GATEWAY_KEY"],
    }
)
```

The copying was needed in the TypeScript SDK, where setting `options.env` replaces the environment entirely.